Certificate authorities (CAs) on a Claude Enterprise MCP tunnel are limited to two. The limit applies to the tunnel as a whole, so it stays at two when the tunnel runs on several clusters or hosts, each with its own install of the tunnel stack. Installs can share a CA. For example, an added Docker Compose host uses the server certificate and CA of the first host, which is the host that was set up first.